Keeping conversations and a CRM in sync, with no need to switch tabs, is the purpose that one Claude marketplace listing states for its plugin. The listing calls the product a sales communication connector and says that it is AI-powered. The plugin in question is Allo, whose page is found at claude.com/marketplace/plugins/allo.